After his father moved in with him, Devon took over the household paperwork. A PDF form needs completing and signing, a stack of bills and bank statements needs reading, he suspects a due date is buried somewhere, and a text message asking for payment looks suspicious. He would like one helper for all of it.

The Desktop Steward plugin, found in the Claude marketplace, names each of these jobs in its listing. It says Claude can "tidy and find files, fill in and sign PDFs, read bank statements and bills, find deadlines, check messages for scams." Devon's form falls under filling in and signing PDFs, the statements and bills under reading, the due date under finding deadlines, and the text under checking for scams. Claude does this work through the Desktop Steward app on Devon's computer, and the app is free.